**A mod hook that blocks the shared thread**

Installed Claude Code mods all run on a single worker thread, called the hooks worker. A hook that hogs this thread, for example a loop with no `await` in it, can make the worker unresponsive. If the worker hangs or crashes and Claude Code can pin that on one mod, it unloads that mod, and its author has to correct the offending hook. The report starts with the mod's name, as in `first-mod was unloaded: it crashed the hooks worker`.